`adspirer-search-advertising-agent` is an agent included in Adspirer Search Ads, the Claude plugin made by Adspirer. It researches paid-search opportunities and competitor ads, plans Google and Microsoft campaigns, and analyzes the search advertising that is connected. Any change it would make requires explicit approval.